# Briefing: Zoom Meeting SDK Component View for Framework Developers

**What it is.** Component View is the embeddable option of the Zoom Meeting SDK for Web; the other option, Client View, fills the page. The Zoom plugin's `zoom-meeting-sdk-web` skill suggests Component View for React, Vue and Angular applications, for meetings that must appear in one specific area of a page, for layouts that require custom positioning and resizing, and for developers who want Promise-based async/await syntax.

**Getting the package.** The recommended installation is `npm install @zoom/meetingsdk --save`. Component View is imported from the `/embedded` path, as shown below, while Client View would use `import { ZoomMtg } from '@zoom/meetingsdk'`.

**Quick start.**

```javascript
import ZoomMtgEmbedded from '@zoom/meetingsdk/embedded';

const client = ZoomMtgEmbedded.createClient();

async function startMeeting() {
  try {
    await client.init({
      zoomAppRoot: document.getElementById('meetingSDKElement'),
      language: 'en-US',
      debug: true,
      patchJsMedia: true,
      leaveOnPageUnload: true,
    });

    await client.join({
      signature: signature,
      sdkKey: SDK_KEY,
      meetingNumber: '1234567890',
      userName: 'User Name',
      password: 'meeting-password',
    });

    console.log('Joined successfully!');
  } catch (error) {
    console.error('Failed to join:', error);
  }
}
```

**Reading the code.** `zoomAppRoot` is the container element for the meeting, and `debug: true` turns on debug logging. `patchJsMedia: true` auto-applies media fixes, and `leaveOnPageUnload: true` cleans up on page unload. The `signature` comes from the application's auth endpoint. Both awaited calls share one try/catch block.

**Two cautions.** The skill says to create the client once, "not on every render!", and its example calls `createClient()` outside `startMeeting()`. The password field of `client.join()` is all lowercase, `password`; the spelling `passWord`, with a capital W, belongs to `ZoomMtg.join()` in Client View.